Where should a workload with protected health information (PHI) run on Claude Platform on AWS? The answer is a separate organization with HIPAA readiness turned on, which takes a Business Associate Agreement (BAA) with Anthropic. The place it must stay out of is any workspace using Enterprise Frontier Safeguards (EFS). That beta feature falls outside BAA coverage and lacks HIPAA eligibility. Before signing, account for a side effect: the BAA makes EFS unavailable on two other platforms.